**We're an agency with client code in PHP, Java and Python. Would one Managed Agents cloud sandbox handle dependency installs for all three?**

The language runtimes and package managers for all three are pre-installed in a Claude Managed Agents (beta) `cloud` sandbox.

* **PHP:** version 8.3, with Composer.
* **Java:** OpenJDK 21, with both Maven and Gradle.
* **Python:** pip, uv and Poetry as package managers.

Compare those versions with what each client project expects, since 8.3 and OpenJDK 21 are the versions provided for PHP and Java. Network access is a per-environment setting, `unrestricted` or `limited`, so check it when installs need to download packages. If you use a self-hosted sandbox instead, none of this is supplied for you: it runs on your infrastructure with whatever your worker provides.